**Q: Our reviewer says we shouldn't count `always_ask` on a sandbox tool as an independent safeguard in the openshell-policy setup. Is she right?**

She is, according to the README of Anthropic's openshell-policy quickstart. The agent can read its own session token, and one of the four base policy routes pinned to its session posts events to that same session. The README notes that the public docs do not say which event types a session token may post. Because that is unspecified, it warns against counting a permission policy such as `always_ask`, on a tool that runs in the sandbox, as a control independent of the agent.